**Handover conversation: a support lead and an engineer on link statuses**

*The team runs an app on Claude Platform OAuth linked billing, which is in beta. Each customer has a user profile, and a connection ties the customer's Claude organization to it.*

**Support lead:** My new hire opened the User profiles page in the Claude Console and sees no link status. Is it broken?

**Engineer:** Check her role. **Linked**, **Unlinked** and **Not linked** are visible only to members with the Admin role, and so is the **Unlink** action.

**Support lead:** Your logs use other words. How do they line up?

**Engineer:** They come from `connection_status.type` in the response to `GET /v1/user_profiles/{id}`, called with our client ID in `oauth_app_id`. **Linked** is `connected`, an active connection to our app. **Unlinked** is `disconnected`: once linked, connections now ended. **Not linked** is `not_connected`, never linked to us.

**Support lead:** Customers who show as unlinked always ask when and why.

**Engineer:** A `disconnected` profile has `last_revoked_at` for when the last connection ended and `last_revoked_reason.type` for the cause. `revoked_by_admin` points to their side: a member of their organization holding the Admin or Billing role unlinked our app. `revoked_by_app_owner` points to ours, either our organization or our back end. Those two are examples, so another value could turn up.

**Support lead:** And if it says **Linked**, I can promise that billing goes to them?

**Engineer:** No. `connected` doesn't promise that a request bills the customer. Our code handles the `403` codes and the two `402` billing errors on every request that bills a customer, whatever the status check returned.